**Symptom: a follow-up to Claude returns an unrelated sentence**

An off-topic reply to "Write another sentence" points to missing history. In the typical case, the user first asked "What is quantum computing?", received an answer, and the application then sent the follow-up alone in a fresh request. With no memory of that earlier question, Claude produces a sentence on a random subject. The cause is the stateless design of the Anthropic API, in which each request is independent and previous messages are not stored.